**Is there a method for telling a Claude tool runner "summarize now, before you continue"? I need the name in TypeScript and in Ruby.**

Both SDKs put one on the runner object. TypeScript calls it `compactBeforeNextTurn()`, and Ruby calls it `compact_before_next_turn`:

```typescript
runner.compactBeforeNextTurn();
```

```ruby
runner.compact_before_next_turn
```

Compaction means summarizing the conversation so far, and these methods let your own code decide when that happens. The alternative is automatic compaction, which fires at a token threshold that you set through the `compact-2026-01-12` beta and a `compact_20260112` edit, with a minimum of 50,000 tokens. In the SDK versions for API version `2026-10-21`, the runner's older client-side options (`compactionControl` in TypeScript, `compaction_control:` in Ruby) are removed.